**Are keyboard tools opt-in on the Claude computer toolset, the way `javascript_exec` is for browsers?**

No. On `BetaAbstractComputerToolset20260801`, the beta computer use class in the Claude Python and TypeScript SDKs, each tool that your driver implements is on by default. The keyboard tools carry a different safeguard. When the class implements `type`, `key`, or `hold_key`, its constructor raises a configuration error until you do one of two things: pass `confirm`, a callable that approves or refuses calls, or turn those tools off with `configs`. A class that overrides `execute` is treated as implementing all three.

Here, `MyDesktop` is your driver class, `display` is your desktop wrapper, and `ask_user()` is your function that asks a person:

```python
desktop = MyDesktop(
    display,
    confirm=lambda context: ask_user(f'Allow the "{context.member}" tool?'),
)
```